# Four misconceptions about Claude Code Projects, corrected

Claude Code Projects is a public beta on Pro, Max, Ultra, Team and Enterprise plans. A project is one ongoing conversation, and the sessions Claude starts from it are called threads.

**"A project is just a way to run sessions in parallel."**
Parallel work is available through several Claude Code features, so it doesn't define a project. The difference is that Claude, not you, starts and tracks the sessions, and each of them begins with the same instructions.

**"It's the same thing as the projects I already have in claude.ai chat."**
Those are classic projects, the earlier kind found in claude.ai chat and Cowork. A classic project keeps conversations and reference files together. It has no threads and no Project coordinator.

**"Creating a project takes over my scheduled tasks."**
Scheduled tasks you create outside a project keep working on their own. The link runs the other way: when you ask for scheduled work inside a project, Claude creates a cloud scheduled task whose runs are threads of that project. You find that task in the project's **Scheduled tasks** view.

**"My teammate and I can share a project, or merge ours later."**
Neither is possible. A project has a single owner and can't be shared with another user, and there is no way to merge two projects into one. If two people each create a project for the same goal, those remain two separate projects, each belonging to its own user.